**Which Claude Code command do you need?**

Start from what you want to happen in Claude Code, then pick the command.

**You want to undo Claude's work.** Use `/rewind`, which returns you to an earlier checkpoint. Claude Code takes a checkpoint automatically with each prompt you send. If the change has already been committed, use an ordinary `git revert` instead.

**You ran out of context partway through a task.** Choose by whether the earlier discussion still matters. `/compact` condenses it into a summary and frees space. `/clear` begins afresh, with CLAUDE.md and your settings still loaded. Long tasks go best as a series of steps with `/clear` between phases.

**You need text out of the terminal.** `/copy` places the last response on the clipboard and `/export` saves the full conversation to a file. Both sidestep the broken copy/paste and scrolling seen over SSH or in tmux, where the terminal UI captures mouse events. To select by mouse anyway, hold Shift, or set tmux to pass mouse events through.

**You need one answer inside a script.** Skip the interactive session:

```sh
claude -p "your prompt"
```

It executes once and prints its result, using your logged-in session or `ANTHROPIC_API_KEY` for auth. CI hooks, pre-commit checks and pipes into other tools are the typical uses.

**You don't know what is available.** `/help` lists what your session offers.

**You hit a bug.** `/feedback`, an alias for `/bug`, files an issue from the terminal. It sends the conversation, code included, to Anthropic.